# Pilot log: four days moving a build-analysis agent onto our own hosts

Our agent runs on Claude Managed Agents (beta) through the Claude API. Its bash commands need to reach an artifact server that isn't publicly routable, so we are trying a self-hosted sandbox. In that arrangement Claude still picks each tool call on Anthropic's side, and a worker, a program we run, executes the bash and file calls on our machines.

**Day 1.** We created a `self_hosted` environment, the environment type for a sandbox you run yourself. The agent needed no rebuild. New sessions and deployments reference the new environment's ID and use the same agent as before.

**Day 2.** Our cloud sessions received the source tree through a `github_repository` session resource and the build logs through `file` resources. Both resource types belong to cloud environments and are gone after the switch. Staging the logs and mounting the repository are now our jobs, and we added both to host preparation.

**Day 3.** One analysis script needed a language runtime that we had never installed anywhere. The cloud sandbox had it among its preinstalled runtimes and packages. A self-hosted sandbox contains whatever the worker provides and nothing more, so we listed every interpreter and package that the scripts call and installed them on the worker side.

**Day 4.** Two more dependencies turned up in review. The agent had been using environment variable credentials stored in a vault, and it had relied on repository skill discovery. Each works only in a cloud environment. We logged both as lost features and paused the rollout until the team decides how the agent will work without them.